**How versioning works in the Claude API**

The Claude API is versioned by date, and each request declares the version it expects in a header named `anthropic-version`. The header is required on every request. A raw HTTP call for the latest version carries this line:

```
anthropic-version: 2026-10-21
```

Developers who use one of Anthropic's client SDKs do not write the header themselves, because the SDK sets it.

A version works as a compatibility promise with two fixed parts. Input parameters that exist in a given version are preserved in that version, and so are the existing output parameters. In general, Anthropic will not break an integration that uses the API the way the reference documents it.

The promise leaves room for growth. Without issuing a new version, Anthropic may introduce additional optional inputs, return additional values in the output, change the conditions that trigger specific error types, and add variants to enum-like output values. An enum-like value is one drawn from a set of named options, and streaming event types are an example. Code pinned to one version can therefore still meet a response field or an event type that did not exist when the code was written.

Three versions appear in the history. `2023-01-01` was the initial release, `2023-06-01` followed with a new streaming format, and `2026-10-21` is the newest. Anthropic's recommendation is to use the latest version whenever possible.